The discovery rule for repository skills in Claude Managed Agents accepts one layout: a named skill directory directly under `.claude/skills` at the root of the mounted GitHub repository.

```text
.claude/skills/<skill-name>/SKILL.md         discovered
.claude/skills/SKILL.md                      not discovered (no skill directory)
.claude/skills/tools/code-review/SKILL.md    not discovered (nested too deep)
```

Also missed are a `skills/` directory outside `.claude` and a `.claude/skills` directory inside a package subdirectory. Skills in a package subdirectory can still surface when the agent reads files under that subtree.